Marta has joined an on-call rotation and wonders what is already being watched on the team's coding agent and what would go unnoticed. The team deployed the CDK stack from Anthropic's riv2025-long-horizon-coding-agent-demo repository, the archived code from the AWS re:Invent 2025 demo. Its infrastructure README names two default CloudWatch alarms: High CPU, set at >90% for 2 periods, and High Memory, set at >90% for 2 periods. Both watch resource utilization. Three further alarms are suggested under "Add more as needed" and are not among the defaults: one for depleted burst credits on EFS (the persistent file storage), one for an unhealthy service, and one for task failures. If Marta wants coverage for those conditions, she has to add the alarms herself.